`Anthropic::BaseModel`, `output_config` and `parsed_output` mark the three stages of a structured outputs call (a request for a schema-conforming response) in the Claude Ruby SDK. A subclass of the first describes the shape. The second receives that class under `format` in `client.messages.create`, beside `model`, `max_tokens` and `messages`. The third, called on the returned message, gives the typed object.

```ruby
class Output < Anthropic::BaseModel
  required :title, String
end

message = client.messages.create(
  model: Anthropic::Model::CLAUDE_OPUS_5_6,
  max_tokens: 1024,
  messages: [{ role: "user", content: "suggest a title for a novel about sailing" }],
  output_config: { format: Output }
)

message.parsed_output
```